**What must a reusable module declare to use Anthropic resources?**

*I'm packaging our Anthropic workspace setup as a shared Terraform module. One submodule only reads data sources and creates nothing. Can I skip the provider declaration there?*

No. The requirement covers data sources as well as resources. Each module that uses either kind from the Anthropic Terraform provider has to name the provider in its own `required_providers` block, with this line:

```hcl
source = "anthropics/anthropic"
```

If a module omits it, Terraform goes looking for a provider called `hashicorp/anthropic` instead, and `terraform init` fails. So check every module in your package, including the read-only one, and give each its own `required_providers` block that points to `anthropics/anthropic`.